"I marked the manual for reuse, ran it once, and it was just as slow." Dev, who writes a support bot for appliance repair, is ready to revert his change. His single test could not have shown a gain, because prompt caching in the Claude API needs two calls before the benefit appears.

The first request with `"cache_control": {"type": "ephemeral"}` still processes all tokens and also stores them in the cache, so its timing resembles a non-cached call. Only subsequent requests with the same `cache_control` read from the cache and speed up. In the Claude Cookbook tutorial from August 14, 2024, run with `claude-sonnet-4-5`, a non-cached call took 6.86s, the cache-creating call 5.96s and the cache-reading call 3.66s. Dev should repeat the request, checking `cache_creation_input_tokens` in the usage stats of the first response and `cache_read_input_tokens` in the second.